Priya runs IT for a design agency and keeps a spreadsheet of who belongs to the "Motion team" group. She updates it by asking the team lead, and it is always a little out of date. She wants to read the roster from the system instead.

The Claude API has a compliance endpoint for this, List Compliance Group Members. It returns the members of one group, so Priya calls it with that group's ID in the path:

```
GET /v1/compliance/groups/{group_id}/members
```

The full URL begins with `https://api.anthropic.com`. The response holds a `data` array with one object per member, each giving the person's `user_id` and `email` along with timestamps for the membership. If Priya tracks three groups, she makes the call for each group ID separately.